**Review of a Claude Tag request before it goes into Slack**

A teammate drafted this first message for a long task in a channel where Claude Tag has been granted several repositories:

```
@Claude fix the failing import and write up what caused it
```

**Comment 1: no repository is named.** Without a name, Claude chooses one from the channel's grants, and its choice may not be the one you meant. If that happens, the fix is a new thread with the right repository in the first message, so naming it now saves a step.

**Comment 2: nothing says where the results go.** Claude works on a thread in an isolated workspace that is recycled after a period of inactivity. Files that existed only there don't survive, and you would have to ask Claude to recreate them. Pushed branches, pull requests and posts in the thread do survive. For long-running work, ask for early commits and pushes, or for drafts posted along the way, and put "push the branch" or "post the file" into the definition of done, meaning the conditions under which the task counts as finished.

Revised message:

```
@Claude in acme/data-pipeline, fix the failing import and write up
what caused it. Commit and push early. Done means: push the branch
and post the write-up in this thread.
```

**Comment 3: a second repository can be added later.** If you need one mid-thread, ask Claude to add it, in the form "add acme/data-pipeline" with the repository you need, and press the **Confirm** button that Claude posts. When the repository isn't allowed for this channel, Claude says so after you confirm.